The user provisioning example in the Zoom plugin's guide "Backend Automation with Server-to-Server OAuth" is a daily cron job scheduled as `'0 0 * * *'`. It gets an access token, fetches new users from an HR system with `getNewUsersFromHR()`, and creates each user with a POST that carries the token as a Bearer token:

```javascript
await axios.post(
  'https://api.zoom.us/v2/users',
  {
    action: 'create',
    user_info: {
      email: user.email,
      type: 1,
      first_name: user.firstName,
      last_name: user.lastName
    }
  },
  {
    headers: { Authorization: `Bearer ${token}` }
  }
);
```